**Copying an edited file can erase what the release changed**

If you paste an edited file from the old archive over its counterpart in a new self-hosted Claude Managed Agents release, the release's own changes to that file are lost. On Docker Compose, redo such edits by hand in the new files. Copying is correct for files you added to the old Compose directory yourself, with one follow-up: verify the relative paths in your own Compose files.